**Planning a GovCloud deployment on bedrock-runtime. Will async tools be there?**

Not on that combination. Async tools, the Claude Messages API feature for answering a slow tool call immediately and sending its result later, aren't available in AWS GovCloud through Amazon Bedrock (bedrock-runtime). That option has a second limit: it supports async tools through InvokeModel only, and Converse doesn't support them.

Within those limits the feature is stable on bedrock-runtime. It's also stable on the Claude API, Amazon Bedrock, Claude Platform on AWS, Claude Models on Google Cloud in both the Anthropic managed and Google managed forms, and Microsoft Foundry. The InvokeModel and GovCloud restrictions are specific to the bedrock-runtime option.